**Do I need both `anthropic-version` and `anthropic-beta` when updating the RBAC group default Claude Code managed settings, or can I drop one?**

Only `anthropic-beta` is mandatory. On `POST /v1/organizations/claude_code/managed_settings/rbac_group_default`, `anthropic-version` is an optional string, whereas every request must send `anthropic-beta` with the value `ce-claude-code-managed-settings-2026-10-06`. Omit the beta header and the response is `404`.

A request that sends both uses these lines:

```bash
-H 'anthropic-version: 2026-10-21' \
-H 'anthropic-beta: ce-claude-code-managed-settings-2026-10-06'
```

The dates in the two values differ, so copy each one exactly. The beta header opts the call into the Claude Code Managed Settings API beta, which is available to Claude Enterprise organizations only.